**Handling an unfamiliar MCP server origin**

A TypeScript Agent SDK application can encounter a server origin string it has never seen, because the list of origins is not closed. The known strings are `sdk`, `plugin`, and eight configuration scopes: `agent`, `claudeai`, `dynamic`, `enterprise`, `local`, `managed`, `project` and `user`. Anything outside that list belongs with the configured sources, and it must not be handled as `sdk`. These strings are the values of the `source` field in `McpServerProvenance`, a type available from Agent SDK v0.3.274.

```typescript
function kind(server: McpServerProvenance) {
  if (server.source === "sdk") return "sdk";
  if (server.source === "plugin") return "plugin";
  return "configured"; // includes unrecognized values
}
```